**Can Claude tell me which Microsoft permissions my connection really has, or is that admin-only?**

Claude can check. The Microsoft 365 connector for Claude includes `get_granted_scopes`, a read-only tool that lists the Microsoft Graph permissions the connector holds for the signed-in user, and it requires no permission of its own.

Three other general read tools sit alongside it for work or school accounts. `search_people` finds people by name or email address with `People.Read`. `get_me` reads your own profile with `User.Read`. `read_resource` reads files, SharePoint pages, emails, calendar events, Teams messages, or meeting transcripts by URI, and the permission it needs depends on what it's reading.